**`too_many_organizations` (400)**

`too_many_organizations` is a 400 error code returned to a Claude for Government tenant usage key when its request covers more than 500 organizations. Tenant usage keys are in beta and read usage and estimated cost across a tenant through the Analytics API. The fix is to narrow the request by naming organizations in `organization_ids[]`, which accepts up to 100 IDs. Organizations that aren't named are left out of the response without an error.